**Q: Claude's thinking feature is listed as eligible for ZDR and HIPAA. Which API endpoint does that statement actually cover?**

It covers `/v1/messages`, the Messages API endpoint, when used with the `thinking` field. That field configures thinking, the reasoning Claude does before it answers. `/v1/messages` with `thinking` is the one applicable endpoint named for both zero data retention (ZDR) and HIPAA eligibility of this feature.

Each eligibility has its own condition. For ZDR, restrictions apply to Covered Models. For HIPAA, thinking titles (short status lines shown while Claude thinks) are excluded, and a HIPAA-enabled organization that sends the `thinking-display-titles-2026-12-01` beta header receives a 400 error.